Yesterday Mei's dependency install ran fine in a Code session in Claude Desktop. Today every command that needs the network fails, although her browser loads the same package registry without trouble. The only change is that her company added a small MDM profile for update timing.

Two conditions together explain the symptom. The profile leaves her local configuration in place, and in that configuration she left **Allowed egress hosts**, the list of hosts that shell commands may reach, at **Not set**. In that case Claude Code's sandbox turns on in Code sessions where it can run, and shell commands reach no host.

Mei can confirm the cause by opening the in-app configuration window and looking at **Capabilities > Allowed egress hosts**. If it reads **Not set**, she adds the hosts that her commands need there.